Diego, a freelance web developer on a Claude subscription, kept losing turns in Claude Code to brief "too many requests" errors from the server, even though he was nowhere near his own usage allowance.

Those errors are transient server rate limits: HTTP 429 responses unrelated to the user's usage limit. Starting with Claude Code 2.1.199, they are retried automatically with backoff for subscribers instead of failing the turn. The change covers subscribers and only those 429s that have nothing to do with the usage limit.

The same release extended retries for anyone who wants more persistence. The environment variable `CLAUDE_CODE_RETRY_WATCHDOG` now raises the default retry count for non-capacity transient errors to 300. It also lifts the cap of 15 that otherwise applies to `CLAUDE_CODE_MAX_RETRIES`, so with the watchdog variable in use Diego can set that value higher than 15.